**Safety Case and Transcript storage needs its own update**

**Safety Case and Transcript storage** is a second workspace setting that can name your old Amazon S3 bucket in Enterprise Frontier Safeguards (EFS, in beta). When it does and you change buckets, select the new bucket under it in the Claude Console, alongside **Sealed Safety Data storage**, and then save. Through the Admin API, set `transcripts_storage` to the new bucket's ID within the same attach request.